Compliance scoring in SEP-1730, the Model Context Protocol (MCP) SDK tiering proposal created on 2025-10-29, gives each SDK a percentage score based on its conformance test results. The score can be displayed as a badge, for example "90% MCP Compliant". Tier 1 (fully supported) requires 100% compliance, Tier 2 (commitment to be fully supported) requires 80%, and Tier 3 (Experimental) has no minimum. These thresholds are the design as accepted when the proposal became Final.